What changed in the market, which competitors turn up in lost deals, and where is demand heading? Answering those three questions before prospecting draws on competitor sites and pricing, ads and social activity, job postings, press, any existing competitor watchlist, and, if HubSpot is connected, win-loss data, described as the sharpest available signal and one that is not public. Observations and inferences always get separate labels, and the research stays limited to targeting rather than growing into a full weekly brief. This inline web research is the first step of the grow-pipeline skill in Anthropic's Small Business plugin.